The trade-study-report skill in Claude for Manufacturing instructs Claude to name what remains unresolved about the option a decision memo recommends. Its `decision-memo.md` reference offers three examples: an untested load case, a supplier not yet qualified for the material, and a tolerance close to demonstrated capability. The instruction applies even when none of these open items changes the recommendation. They are recorded in the memo's Residual risks section.